**How to involve reviewers early in an agentic code modernization**

These steps follow advice from Anthropic's forward deployed engineers in "How to prepare for AI-driven code modernization projects" (September 23, 2026). The *certificate* is the set of conditions every change must meet. The *promotion policy* is the tiered review path that takes changes to production.

1. **Write the certificate with the people who will review and promote changes.** Bring in the developers, user groups, and business leads who depend on the codebase while the certificate and the agentic workflow are still being designed. Their expertise shapes what gets measured, and taking part early earns their buy-in when changes reach review.

2. **Test the finished certificate with one question.** Ask whether these people would be comfortable merging on its evidence alone. If they see their own bar in it, the promotion policy can be lighter.

3. **Design the output format together.** Agree on the information and format that make review fastest, and on which signals give more confidence than others. Have reviewers look at early sample outputs in Step 5, when the workflow is built and refined.

4. **Direct expert time at risk.** Subject matter experts (SMEs) will not read every final diff. Let them go straight to the changes in the highest-risk tiers, and to the flagged agent decisions inside each one, without wading through large diffs.

Much of this moves SME hours to the front of the project, reversing the traditional, non-agentic pattern in which review happens at the end. SME feedback tunes the certificate and workflow before the full modernization begins, and SME sign-off on samples further justifies a lighter review path where confidence is high.